Enabling Resumable Messages, which is in beta, on a streaming Claude Messages API request gives two cases their own recovery steps. The first is a stream that reaches `max_tokens` or the server timeout: it ends with a stop reason and can be resumed if the `message_delta` event has a resumption token, though the timeout sometimes ends in a `timeout_error` instead. The second is a stream that fails on a request that sent a resumption token: send that request again with the same token.